A financial workflow that should run either as a Claude Cowork plugin or through a Managed Agent wrapper needs only one definition in Claude for Financial Services (anthropics/financial-services). Both routes point at the same folder, `plugins/agent-plugins/<slug>/`. That folder holds a system prompt and the skills the prompt relies on, packaged as a self-contained plugin that carries a workflow from start to finish. The repository's name for this kind of package is an agent.